Two teams at a drone survey firm both build agents that remember notes about field sites. One team uses the Claude API and the other uses Amazon Bedrock, and they hope to share Terraform resource blocks unchanged.

They can't, because the Anthropic Terraform provider (beta) names these types separately:

| Resource | Managed Agents | Managed Agents on Amazon Bedrock |
| --- | --- | --- |
| Agent | `anthropic_beta_agent` | `anthropic_beta_bedrock_agent` |
| Memory store | `anthropic_beta_memory_store` | `anthropic_beta_bedrock_memory_store` |
| Memory | `anthropic_beta_memory` | `anthropic_beta_bedrock_memory` |

The Bedrock team sets `platform = "bedrock"`, `aws_region` and `aws_account_id` in its provider block, leaves out `organization_id`, and uses only the Amazon Bedrock types. It also runs Terraform as an IAM role, not an IAM user, and unsets `AWS_BEARER_TOKEN_BEDROCK`, since the provider stops otherwise. Each team takes arguments from its own resource type's page on the Terraform Registry.